Twenty seats and an annual commitment are the entry conditions for Anthropic's plan for deploying Claude across a workforce. Each seat costs US$20 a month before tax, with billing done annually, and what the team uses is charged at API rates. Anthropic notes that usage limits apply and that it may change prices and plans at its discretion. These are the terms of the Claude Enterprise plan.